**Linear's notification mutations**

`notificationMarkReadAll`, `notificationUpdate` and `notificationArchive` are the three Linear GraphQL mutations for handling inbox notifications that the `linear-api` skill in Anthropic's claude-tag-plugins repository documents. The first marks every notification as read. The second works on one notification, identified by `id`, and either marks it read through `readAt` or snoozes it through `snoozedUntilAt`. The third archives a notification.

```graphql
notificationMarkReadAll(input)
notificationUpdate(id, input: {readAt, snoozedUntilAt})
notificationArchive(id)
```